A translator of board-game rulebooks works from the terminal with `ant`, Anthropic's command-line tool for Claude. Her publisher asks that her usage run through its AWS account, and she looks for a client object to configure, as the SDK examples do.

The `ant` CLI has no client to construct. Two environment variables direct its commands to Claude Platform on AWS, the Anthropic-operated service with AWS IAM access control and AWS Marketplace billing:

```bash
export AWS_REGION="..."
export ANTHROPIC_AWS_WORKSPACE_ID="..."
ant auth status
```

With both set, `ant` commands go to Claude Platform on AWS. The one exception is `ant beta:worker`, which these variables do not redirect.

The last line matters because `ant` doesn't throw an error when the workspace ID is missing. A forgotten export could pass unnoticed, so she runs `ant auth status` to confirm the setup before starting on a rulebook.